**How a request says who sent it**

Ingrid is hand-writing JSON messages to test a server. She wants each message to state which protocol revision it speaks, which program sent it and what that program supports, and she was about to invent her own top-level fields for this.

Model Context Protocol (MCP) version 2026-07-28 already defines where this goes. Every request carries the protocol version and client capabilities in `_meta`. In a `prompts/get` request, which retrieves a prompt template, `_meta` sits inside `params` and looks like this:

```json
"_meta": {
  "io.modelcontextprotocol/protocolVersion": "2026-07-28",
  "io.modelcontextprotocol/clientInfo": {
    "name": "example-client",
    "version": "1.0.0"
  },
  "io.modelcontextprotocol/clientCapabilities": { "elicitation": {} }
}
```

The first key holds the version string. The second is an object with the client's `name` and `version`. The third lists capabilities, here elicitation, through which a server can ask the user to confirm something. All three keys begin with `io.modelcontextprotocol/`.